The labels "(Anthropic managed)" and "(Google managed)" mark two separate products that share the stem "Claude Models on Google Cloud". The first label means that Anthropic operates the service. The second means Claude on Vertex AI, which Google operates and which belongs to Google Cloud's Agent Platform. Drop the label and the remaining name covers both offerings, so it settles nothing about which one is in use. Plain "Google Cloud" is just as ambiguous.